**Q: In Rust I use `anthropic::platforms::google_cloud::Client::from_env()?`, which takes no arguments. How do I swap in a different workspace for Claude Models on Google Cloud (Anthropic managed) without touching the environment?**

Start from the builder instead. `google_cloud::ClientBuilder::from_env()` offers `.project()` and `.workspace_id()`, and whatever you pass to them beats the environment's project and workspace ID.

Java works the same way with camelCase naming: call `.project()` and `.workspaceId()` on `GoogleCloudBackend.builder().fromEnv()`. C# differs in shape, because the overrides are `Project` and `WorkspaceId` on the options type `GoogleCloudClientOptions`.

In each of the three languages, the explicit value wins over variables like `ANTHROPIC_GOOGLE_CLOUD_PROJECT` and `ANTHROPIC_GOOGLE_CLOUD_WORKSPACE_ID`. The Google Cloud clients for Rust, Java and C# are beta releases.